Restrictions for Covered Models qualify the zero data retention status of unbuffered tool input delivery in the Claude API, which is otherwise Eligible. The HIPAA status for the same capability is Eligible and has no such note attached. Both describe what happens on `/v1/messages` when a streaming request receives a tool's parameters in fragments that the server has not buffered or validated as JSON. That capability is called fine-grained tool streaming.